**Q: I'm new to this and not very technical. What sorts of questions can I put to Claude once the Motley AI plugin is set up?**

Five kinds are named in the Motley AI listing in the Claude marketplace: KPIs (key performance indicators), trends, comparisons, rankings and breakdowns. The answers are computed from your governed definitions, meaning the shared metric definitions kept in Motley's semantic layer over your connected business database. If a metric such as active customers has been defined in that layer, a question about its trend is computed from that definition. Motley's listing says this keeps numbers consistent and lets you see how each one was calculated.